# Troubleshooting: `Agent terminated early due to an API error`

**Symptom.** Claude Code delegated work to a subagent (a helper agent that handles a task for the main conversation), and this came back instead of a result:

```text
Agent terminated early due to an API error: <error detail>
```

**Cause.** One of the subagent's API requests failed for good, so it quit with the task unfinished. Typical triggers are a usage limit being reached or the retries for a server error running out. The message exists in Claude Code v2.1.199 and later. Earlier versions passed the API error text to Claude as though the subagent had returned it as its answer.

**Fix.**

1. Read the text after the colon. It names the underlying problem, such as a usage limit or a server error.
2. Follow the recovery steps for that underlying error.
3. When it has cleared, ask Claude to run the task again, or resume the subagent.

**When the message doesn't appear.** A foreground subagent that had already written text before a rate limit, overload, or server error cut it off is handled differently: Claude gets the partial text, marked as incomplete. A subagent that had only made tool calls has no such text and produces the error. In v2.1.199 itself, that tool-calls-only case returned an empty partial result.

**If the detail names a weekly limit you didn't expect.** On a subscription plan, usage draws on the session allowance and the weekly allowance simultaneously. One burst of heavy activity, such as a large workflow fanout, can empty the weekly allowance before the session window has reset.